**Worked example: triaging a recommendations feature**

A user of the privacy-legal plugin from Anthropic's anthropics/claude-for-legal repository wants to know whether a planned feature needs a privacy impact assessment (PIA). The use-case-triage skill exists for this kind of request, along with phrasings such as "privacy check on X" or "triage this feature" and descriptions of new processing activities or vendor relationships. The command takes a description of the activity as its argument:

```
/privacy-legal:use-case-triage "New feature that uses behavioral data to personalize content recommendations"
```

The skill's instructions lay out the path from there. If the description is too vague, Claude is to clarify the activity before classifying anything. Three checks then run in order:

1. The house trigger check applies the company's own PIA trigger criteria.
2. The mandatory check for a data protection impact assessment (DPIA) applies if GDPR is in the company's regulatory footprint.
3. The privacy policy conflict check compares the activity with the policy.

The outcome depends on the company's configuration, so the feature has no fixed answer. Two of the four possible classifications show how the next step changes; the others are DPIA MANDATORY and STOP.

With PROCEED, the feature needs no PIA, and standard safeguards apply. With PIA REQUIRED, an assessment has to be done before or alongside deployment, and the skill offers to continue into PIA generation. The user would not yet have an assessment in hand at that point. Triage is the faster, upstream step that settles whether an assessment is needed and on what terms, while the deep work belongs to the plugin's PIA generation skill.